**LocalDNS on AKS and NodeLocal DNSCache: tested addresses and the fix**

LocalDNS on Azure Kubernetes Service (AKS) and NodeLocal DNSCache are DNS servers on a cluster's nodes. Self-hosted Claude Managed Agents sandboxes test them on TCP port 53 at startup when `egress.mode` is `closed` or `gateway`: `169.254.10.10` and `169.254.10.11` for LocalDNS, `169.254.20.10` for NodeLocal DNSCache. A sandbox that gets through refuses to start. Turn the node DNS server off, and change any `gke.dns` value in `cma-values.yaml` so that it matches the new setup. NodeLocal DNSCache can also answer at the cluster DNS address.